A user who asks Claude for a flow field, a particle system, generative art, algorithmic art or art created with code is making the kind of request that one of Anthropic's published skills covers. That skill is meant to produce p5.js art that relies on seeded randomness and lets parameters be explored interactively. It is called algorithmic-art, and its instructions are kept in the file `skills/algorithmic-art/SKILL.md` of the GitHub repository anthropics/skills.